Corrected spectra, a standard curve fit, a histogram of cell sizes and a set of integrated peak results all count as processed data when instrument output is converted to the Allotrope Simple Model (ASM). The instrument-data-to-allotrope skill (Bio-Research plugin) says where each belongs in its field classification guide. Baseline-corrected data and fitted curves are stored in the `processed-data-document`. The cell size histogram uses the field `cell-diameter-distribution`, and the integrated peaks use the field `peak-list`.